**Project README: car insurance support assistant on the Claude API**

**Purpose**

This Python project follows Anthropic's customer support agent guide. The chatbot has three responsibilities: answering product questions, staying on topic and generating quotes through tool use, in which Claude requests a tool and works with the response it gets back.

**Requirements**

- Python 3.10 or later
- A Claude API key, set as the `ANTHROPIC_API_KEY` environment variable

**Installation**

A single command installs the three required packages, `anthropic`, `streamlit` and `python-dotenv`:

```bash
pip install anthropic streamlit python-dotenv
```

**Intended behavior at the start of a chat**

Once a customer opens the support chat, Claude greets them warmly and initiates conversation. A question about insurance for a new electric car gets relevant information about electric vehicle coverage. When the customer digs into needs that are unique to electric vehicle insurance, Claude should give accurate, informative answers and include links to the sources.

**Intended behavior at the end of a chat**

The closing stretch begins when the quote generation API tool has returned its response information. Claude synthesizes that information into a natural response and presents the quote to the customer. Follow-up questions are answered as needed. Finally, Claude points the customer to the next steps in the insurance process and closes out the conversation.

**Reviewing a transcript**

Compare a conversation with the two behavior descriptions above. An answer on unique electric vehicle needs that offers no source links departs from the ideal interaction, and so does an ending that gives no guidance on next steps.